**Remove a Telemetry Destination Workspace**

Remove a Telemetry Destination Workspace belongs to the beta organization endpoints of the Claude API. Its job is to remove one workspace from a telemetry destination's workspace list. The request uses the `DELETE` method, with `{destination_id}` identifying the destination and `{workspace_id}` identifying the workspace to take off that destination's list.

```
DELETE /v1/organizations/telemetry_destinations/{destination_id}/workspaces/{workspace_id}
```